**Q: I installed a newer Bash on my Mac and my terminal uses it. Will the Managed Agents worker's `bash` tool pick up that version too?**

No. The `bash` tool of a self-hosted Claude Managed Agents worker (beta) runs `/bin/bash` directly and doesn't consult `PATH`. On macOS, the binary at that path is the system Bash 3.2, so that's the version the tool runs, whichever Bash comes first on your `PATH`.

The rule covers every prebuilt worker, whether it's the `ant` CLI worker or an SDK worker. Each needs a Linux or macOS host with `/bin/bash` present at that exact path.